**Q: Since the Claude Code routine trigger API is experimental, I assume every call has to carry `anthropic-beta: experimental-cc-routine-2026-04-01`. Correct?**

That header is optional. The routine fire endpoint, `POST https://api.anthropic.com/v1/claude_code/routines/{routine_id}/fire`, starts a run of a saved routine in Claude Code on the web, and it accepts requests whether or not they include `anthropic-beta: experimental-cc-routine-2026-04-01`. A script that sends it is accepted, and so is one that leaves it out.

The headers you do need are `Authorization` with the per-routine bearer token and `anthropic-version`, plus `Content-Type: application/json` when there is a body. Omitting the beta header doesn't make the API stable: request and response shapes, rate limits and token semantics might still change.